**`reactionCreate` and `reactionDelete`**

`reactionCreate` adds a reaction through the Linear GraphQL API. The target is a comment, an issue or a project update, identified by `commentId`, `issueId` or `projectUpdateId`. According to the linear-api skill's reference in anthropics/claude-tag-plugins, `emoji` is the shortcode, for example `"+1"` for 👍. `reactionDelete(id)` removes a reaction.

```graphql
reactionCreate(input: {commentId | issueId | projectUpdateId, emoji})
reactionDelete(id)
```